Setting up a new plugin marketplace, linking a marketplace to a repository, or removing a marketplace is work done in claude.ai. A Claude Enterprise team writing a script to automate those steps cannot use the Plugins API for them. What the API does provide is a way to read the marketplaces that Plugins live in, through the List Plugin Marketplaces endpoint (`GET /v1/organizations/plugin_marketplaces`).